"It says I need a plugin-reading permission, and my key doesn't have one." A developer at a professional sports league is adding version history for staff Claude add-ons to an internal wiki, and the only key on hand was issued for audits.

The key may already be enough. In the Plugins API, which serves Claude Enterprise organizations, any endpoint described as requiring `read:plugins` also accepts a key with `read:org_audit` or `read:compliance_org_data`. So `GET /v1/organizations/plugins/{plugin_id}/versions` works with the `read:org_audit` key.

Two limits apply to this substitution. Neither scope allows marketplace validation, the check of marketplace content before it is connected, although `read:plugins` does. And `read:compliance_org_data` opens the `GET` endpoints only while the Compliance API is on. The wiki validates nothing, so it needs no new key.